**An edited history, a successful response, and missing reasoning**

Say your app alters the `tools` list partway through a conversation with `claude-fable-5-2` while sending `prefix_mismatch_behavior: "drop_block"` and the `thinking-binding-controls-2026-08-01` beta header. The request succeeds, but thinking blocks after the change no longer match the content they recorded, so the Claude API discards them. Your task is to track down the edit your code made. Each discarded block shows up in `input_transformations` with type `thinking_dropped` and reason `prefix_binding_mismatch`.